Building an email campaign in Poptin and getting it out involves several tasks: creating, editing and designing it, reviewing whether it is ready to launch, sending approved tests, and sending or scheduling it with confirmation. Existing campaigns may also need to be paused, resumed or deleted. In the Claude marketplace plugin Email Campaigns & Newsletters - Poptin, all of these tasks are handled by the skill called `manage-poptin-email-campaigns`.